One developer on a two-person startup team works in JetBrains, and the other lives in the terminal. Both want to send their assistant off on a side investigation without writing any configuration.

Asking in conversation is enough. Anthropic's guide calls this the most flexible way to invoke Claude Code subagents, which are isolated Claude instances with their own context windows. It works across all Claude Code interfaces: terminal, VS Code, JetBrains, the web and desktop applications. The guide lists natural language patterns that it says reliably invoke subagents, including:

- "Use a subagent to explore how authentication works in this codebase"
- "Have a separate agent review this code for security issues"
- "Research this in parallel. Check the API routes, database models, and frontend components simultaneously"

Being explicit about scope, parallel execution and desired output matters, according to the guide.